**Measuring tokens and time across Claude's effort settings**

How many tokens does a given prompt use at each of Claude's effort levels, and how long does each run take? A developer on Claude Platform can answer by measurement. Take a single prompt, run it once at each effort level, record the token usage and the elapsed time, and set the figures side by side. Anthropic provides this experiment among its thinking examples, where it is named "Comparing effort levels."